**Same plan, different Claude interface**

*My coworker and I are on the same plan. She has a single conversation for chat and Cowork, and I still have two options. Is something broken on my side?*

That difference alone isn't a sign of a fault. Access to the unified Claude experience, which joins chat and Claude Cowork in one conversation, can vary even between accounts on the same plan. On Enterprise plans, your role can also affect whether you have it. A message box that offers both **Chat** and **Cowork** tells you the unified experience hasn't been enabled for your account yet. Team and Enterprise users can ask an Owner whether **Chat and Cowork unified** is turned on for them.